**Reducing data before it reaches a `/build-dashboard` file**

The build-dashboard skill, part of the data plugin in Anthropic's knowledge-work-plugins repository, produces dashboards as fully self-contained HTML files. The data is embedded inside the file, and the file can be shared with anyone by sending it. Each dashboard is a point-in-time snapshot, so for a real-time dashboard the skill suggests considering a connection to a BI tool instead.

For large datasets the skill recommends pre-aggregation, which means summarizing the data before embedding it. The approach it warns against is embedding raw rows and aggregating them in the browser. Its illustration sets a 50,000-row array against a small `CHART_DATA` object:

```javascript
// DON'T: embed 50,000 raw rows
const RAW_DATA = [/* 50,000 rows */];

// DO: pre-aggregate before embedding
const CHART_DATA = {
    monthly_revenue: [
        { month: '2024-01', revenue: 150000, orders: 1200 },
        { month: '2024-02', revenue: 165000, orders: 1350 },
        // ... 12 rows instead of 50,000
    ],
    top_products: [
        { product: 'Widget A', revenue: 45000 },
        // ... 10 rows
    ],
    kpis: {
        total_revenue: 1980000,
        total_orders: 15600,
        avg_order_value: 127,
    }
};
```

The object has three parts: a monthly revenue series of 12 rows, a top-products list of 10 rows, and a set of KPI totals.

Separate ceilings apply to what each chart draws. A line chart should hold fewer than 500 data points per series, and a longer series should be downsampled. A bar chart should show fewer than 50 categories. A scatter plot is capped at 1,000 points, and larger datasets should be sampled. The 12-row monthly series and the 10-row product list in the illustration sit well inside the line and bar limits.